**What to send an administrator when a Claude Desktop SSH login keeps failing**

A remote machine that goes on refusing your login from Claude Desktop is a matter for that machine's administrator, who should receive three things. The first is your username. The second is the output from trying the connection with `ssh -v` in a terminal. The third is the fingerprint of any key that you use to sign in. You get that last item on your computer with the command below, substituting your own key file for the path shown:

```bash
ssh-keygen -l -f ~/.ssh/id_ed25519.pub
```